Absent from both Bedrock lists but present on all the other platform lists: that pattern applies to three models when the goal is switching effort between turns. A team on AWS can reach them through Claude Platform on AWS, though not through Amazon Bedrock or Amazon Bedrock (`bedrock-runtime`). They are also supported on the Claude API, both Google Cloud forms and both Microsoft Foundry hostings. The models are Claude Opus 5, Claude Sonnet 5.5 and Claude Haiku 5.5, and the Messages API beta in question is per-message effort.